Two columns went blank in a pet-grooming franchise's settings screen, the ones showing each instruction folder's label and its newest revision. The change arrived with a commit that stopped sending `skills-2025-10-02` to the Claude API.

Both columns read fields that the Skills API renames once that beta header is removed. The label of an Agent Skill was `display_title`, limited to 64 characters and unique per workspace. It is now `display_name`, which allows up to 255 characters, may repeat across Skills, and is derived from the `name` in `SKILL.md` when omitted.

The pointer to the newest version changes in name and in content. `latest_version` held an epoch-microsecond string like `"1759178010641129"`, while `latest_version_id` holds a version ID like `"skver_01AbCdEfGhIjKlMnOpQrStUv"`. The developer should rename both reads, widen the label column, and stop using the label as a unique key.